**Q: My first Zoom Windows Meeting SDK project won't compile. Some errors mention `uint32_t` and `AudioType`, and others complain about an abstract class. Are these one problem or two?**

They are two problems, according to the zoom-meeting-sdk-windows skill in the partner-built Zoom plugin (anthropics/knowledge-work-plugins). Build errors involving `uint32_t`, `AudioType` and similar names come from SDK header dependencies. The skill's fix is to correct the include order, covered in `troubleshooting/build-errors.md`. Abstract class errors come from missing virtual method implementations, and the fix is to implement all the required ones. Its interface methods reference, `references/interface-methods.md`, lists those required virtual methods as 6 auth plus 9 meeting methods.